**Paused Claude API response, programmatic tool calling, two IDs: `srvtoolu_abc123` and `toolu_def456`. Which one goes in my result?**

Use `toolu_def456`, the `id` of the `tool_use` block that asks for your tool. The other ID, `srvtoolu_abc123`, identifies the `server_tool_use` block, which is the code execution run that made the call, and it isn't the value for your `tool_use_id`. Programmatic tool calling lets Claude's code call your tools, and you answer each call with a `tool_result` whose `content` is a string, such as rows serialized as JSON. As a Python dict:

```python
{
    "type": "tool_result",
    "tool_use_id": "toolu_def456",
    "content": '[{"customer_id": "C1", "revenue": 45000}, {"customer_id": "C2", "revenue": 38000}]',
}
```